**I figured the earnings command in Anthropic's financial-services repo refreshes the DCF and comps in every single report. True?**

Not in every report. The report structure of the earnings command in the equity-research plugin of anthropics/financial-services attaches a condition: "Updated DCF/comps if material". That item sits in the valuation pages, pages 8-10, next to price target justification and scenario analysis, which carry no such condition. The pages just before them, 6-7, are the thesis update, and they cover what's changed, risks and catalysts, and the investment recommendation. The repository's README says its agents draft work product for review by a qualified professional, do not make investment recommendations, and stage every output for human sign-off.